**Halving the cost of a firmware backlog**

A router manufacturer's verified security team has years of firmware source to inspect for defects. Its script loops through the files one call at a time with Claude Mythos 5, although nobody reads the results as they arrive.

Claude Mythos 5 is priced at $10 per million tokens (MTok) of input and $50 / MTok of output. If the backlog comes to 20 million input tokens and 2 million output tokens, the loop costs $200 plus $100, or $300. Sending the same requests through the Batch API applies a 50% discount to both input and output, which makes the effective rates $5 and $25 / MTok and brings the total to $150. Since output tokens cost five times as much as input tokens, asking for concise findings also lowers the bill.